# Stream or wait? Choosing a response mode for server-side fallback

Server-side fallback (beta `server-side-fallback-2026-07-01`, on the Claude API and Claude Models on Google Cloud, Anthropic managed) retries a classifier-refused request on another model when the request includes `fallbacks`. It works in both response modes, and Anthropic documents what a response holds after a fallback for each one, together with what to send back on the following turn. In either mode the caller gets one response per request, even if a refusal and a retry happened along the way.

**Pick streaming when a person is reading the text live.** The first model may already have produced output when the refusal arrives, and a second model then takes over in the middle of the stream. The application can go on showing text as it comes in and flag the spot where the handover occurred. It can also determine which model answered, which is useful for a label under the reply.

**Pick non-streaming when you use the tool runner.** With `fallbacks`, the tool runner works without streaming, while a stream can fail after a fallback.

**Check these cases before you stream:**

| Situation | What to expect |
| --- | --- |
| Output length budget | Each attempt's `max_tokens` limits only that attempt's output, so the stream's total can be higher |
| Structured outputs | After a refusal partway through, unfinished JSON can precede the `fallback` block, so read the last `text` block |
| Message threads | Send `fallbacks` on every request of the thread or on none. A turn written by a fallback model isn't stored |

Batch processing is outside this choice, because it doesn't accept `fallbacks`.